Lucía builds a calendar integration as a remote Model Context Protocol (MCP) server. She has signed in through the browser and clicked the consent button, but she wants to see whether the login really went through and which permissions she was given. Her habit so far has been to search the server logs.

The MCP Inspector has a view for this called Connection Info. After a completed OAuth flow it shows three things: the authorization status, the dynamically registered client (the client identity that the Inspector obtained through dynamic client registration), and the granted scopes, meaning the permissions attached to the token. Lucía can open Connection Info once the flow has finished, confirm the status, and compare the granted scopes with the ones that her calendar tools require.